**What to gather before asking Claude for a grant report**

Four items should be ready before a nonprofit asks Claude to draft a report on a grant. First is the form or template that the funder uses for reports. Second is the grant agreement or award letter. Third are the outcomes achieved during the reporting period, and fourth is the spending broken out by budget line. These are the inputs for `/grant-reporting`, the Claude for Nonprofits skill in Claude Cowork that writes the draft.